**I have my own agent loop and don't want to adopt someone else's framework. Can I still run the desk_agent eval from the Claude Cookbooks?**

Yes. The desk_agent package, the auto-claims eval behind the latency cookbook in anthropics/claude-cookbooks, depends only on the standard library and makes no API calls itself, so any agent loop can drive it. It supplies four things: the tasks, the system prompt, the simulated tools and the graders. Inside, `_gen/` contains the policy manual's text, the parts catalogue and a grader for each task type, while the data is read from `items.json` and `ledgers.json` in `data/final/`. The generators and solvers that produced the tasks and their answer keys are not shipped with the package.